`organization_id`, the query parameter that tells the Claude Plugins API's Get Plugin endpoint which organization to read, is generally optional but has one mandatory case. A key with no organization of its own must always pass it when calling `GET /v1/organizations/plugins/{plugin_id}`. The value is an organization's UUID or its `org_`-prefixed ID. Access to the Plugins API is restricted to Claude Enterprise organizations that do not have HIPAA readiness enabled.